**The Prior Auth Review Sample Skill for Claude: Purpose and Scope**

The Prior Auth Review sample skill, also called the Prior Authorization skill, gives Claude a way to carry out a first pass on a prior authorization request. Its input is the request packet, meaning the documentation that accompanies the request. The skill digests that documentation and prepares results for a person to examine.

The intended users are payer clinical reviewers. The skill is designed for reviewers who need to significantly reduce the time it takes to reach an initial recommendation and who want to do so without writing code from scratch.

Its work falls into two stages. In the first stage, the skill runs several initial checks on the packet. These include:

- NPI Physician Registry
- ICD-10 Lookup
- CMS Coverage Database
- CPT Codes

In the second stage, the skill turns to the clinical content. It extracts clinical data from the packet and uses that data to summarize the argument for medical necessity. It also confirms that all the required documentation is present.

The word "initial" describes both the checks and the recommendation that the skill helps a reviewer reach. The checks are meant to be verified by a human reviewer, and this condition covers each of the four listed above. A reviewer who receives the result of an ICD-10 Lookup or a CMS Coverage Database check from the skill therefore still confirms that result personally.